**Q: If I swap between current Claude models and never set effort, do they all start from the same setting?**

They don't. Effort is the parameter that steers adaptive thinking, the mode in which a model decides for itself how much to think. Its default on the Claude API is `high` for Claude Fable 5.2 and Claude Mythos 5.2. For Claude Opus 5.6, Claude Sonnet 5.6 and Claude Haiku 5.5 the default is `medium`. Switching from Opus 5.6 to Fable 5.2 with effort unset therefore moves you from `medium` to `high`.

Thinking support varies a little as well. Fable 5.2, Mythos 5.2, Opus 5.6 and Sonnet 5.6 have adaptive thinking always on. Haiku 5.5 has adaptive thinking too, but without the "always on" designation.